**Classifier refusal fallbacks, router switches and retries from Claude Fable 5.2**

A classifier refusal fallback, a router switch and a client-side retry can each hand a Claude Fable 5.2 conversation to a different model, Claude Fable 5.1 among them. The API removes any thinking blocks (earlier reasoning) that the new model can't read and lets the request succeed. Input tokens removed this way aren't billed. The receiving model then proceeds without that reasoning, which can push up both cost and latency on the first turn following the switch.